The `claude_file_*`, `claude_proj_doc_*` and `claude_artifact_version_*` IDs on Claude Compliance API Activity Feed activities lead to the name or title that the activity omits. Pass the ID to the matching metadata endpoint for files and artifacts, using a Compliance Access Key with the `read:compliance_user_data` scope. The lookup cannot be done after the file, document or artifact is deleted, or when the activity has no such ID.